The Claude add-in for Outlook reads the user's mailbox and calendar through Microsoft Graph. That access requires a one-time admin consent for the whole tenant, and the requirement holds regardless of which cloud serves the model. Administrators should run the consent command of the claude-for-msft-365-install plugin, `/claude-for-msft-365-install:consent`, before deploying. Otherwise every user hits "Need admin approval" the first time they open the add-in.